**Q: For listing a thread's events in Managed Agents, I assumed the thread ID alone was enough. Do I really need the session too?**

You need both. The beta List Session Thread Events endpoint in the Claude API has two path parameters, `session_id` and `thread_id`, and each one is a string. The first names the Managed Agents session, and the second names the thread within that session whose events you want. They are part of the URL itself, not query parameters or body fields:

```
GET /v1/sessions/{session_id}/threads/{thread_id}/events
```

Keep the session ID alongside the thread ID in your application so that you can build this path when you fetch the events.